The official Java SDK for the Claude API was first released on December 17, 2024, at the alpha stage, and the official Go SDK came out in alpha on that date too. Java was the first of the pair to advance, moving from alpha to beta on January 31, 2025. The repositories are `anthropics/anthropic-sdk-java` and `anthropics/anthropic-sdk-go` on GitHub.